A data engineer needs a job to pull records from a FHIR sandbox at three in the morning, when nobody is there to log in. SMART Backend Services authorization is meant for automated system-to-system access without user interaction. It starts with the client creating a signed JWT assertion. The Python example in smart-auth.md, part of the fhir-developer skill in Anthropic's Claude for Healthcare plugin, builds it this way:

```python
now = int(time.time())
claims = {
    "iss": CLIENT_ID,
    "sub": CLIENT_ID,
    "aud": TOKEN_ENDPOINT,
    "exp": now + 300,
    "jti": str(uuid.uuid4())
}
assertion = jwt.encode(claims, PRIVATE_KEY, algorithm="RS384")
```

Both `iss` and `sub` hold the client ID, and `aud` is the token endpoint. The expiry `exp` is 300 seconds from now, `jti` is a UUID, and the private key signs the claims with RS384.